`role` and `workspace_role` are separate parameters in the Claude Admin API. In the Python SDK, `role` goes to `client.organization.users.update` and sets an organization-level role such as `developer`. `workspace_role` goes to calls under `client.organization.workspaces.members` and governs access to one workspace, with values such as `workspace_developer` or `workspace_admin`. A Claude Console organization sends these changes with an access token from `ANTHROPIC_AUTH_TOKEN`, with `ANTHROPIC_API_KEY` unset.

```python
client = anthropic.Anthropic()

client.organization.users.update("user_01WxYzAbCdEfGhJkMnPqRsTu", role="developer")

client.organization.workspaces.members.add(
    "wrkspc_01JwQvzr7rXLA5AGx3HKfFUJ",
    user_id="user_01WxYzAbCdEfGhJkMnPqRsTu",
    workspace_role="workspace_developer",
)
```